A contractor named Sofia told the pull request agent in her personal settings to handle reviewer comments, yet in one client's repository it leaves them alone. She suspects that her settings were lost.

More likely the repository has its own rules. Once PR Steward, the agent that works on GitHub pull requests, has started, it settles disagreements like this:

- Where your own PR Steward settings and the repository's `.claude/skills/steward/SKILL.md` disagree, the repository's file applies.
- Your comments on the pull request override your own settings on that pull request.
- A comment that asks PR Steward to stop or hold off also overrides the repository's file.

If the client's file says to leave human reviewers' comments to the author, that rule beats Sofia's setting. She can still halt work that the file calls for by commenting on her pull request, starting with `@claude`, and asking PR Steward to hold off.